**Q: Claude Code extension installed in VS Code. Where's the chat?**

Open any file in your project, then look at the top right of the editor for the Claude icon, which is an orange starburst. Clicking it opens the chat panel, where your conversation with Claude appears next to the files you're working on. If the panel shows a sign-in screen, sign in first and finish in your browser. After that, find the prompt box, the text field at the bottom of the chat panel. Type your question there and press `Enter` to send it to Claude.